Under Specialized Access in Anthropic's Cyber Verification Program, every device that an Approved User uses to reach the granted workspace needs active protection: either an endpoint detection and response agent set to block or prevent mode, or application allow-listing or deny-listing set to enforce mode. The customer has to control and manage it, and operating-system updates have to arrive automatically or on a regular schedule. Personal devices are out, while a managed virtual desktop or enclave at the same standard counts. This is Managed Devices and Malware Protection, which a government entity's independently assessed FISMA Authority to Operate, or an equivalent national scheme, can satisfy.